An age above 130 years, a weight below 0.3 kg or above 700 kg, or a height under 20 cm or over 275 cm almost certainly points to a unit or transcription error, so the extracted value is flagged but retained. The full intervals are [0, 130] years, [0.3, 700] kg and [20, 275] cm, and they are not meant as normal ranges. They come from the default sanity bounds in clinical-note-extract, an Anthropic skill in the anthropics/healthcare GitHub repository, applied when a schema has no `range`.